**Q: Quickest route from chart 2 to chart 3 for an MCP tunnel with the "This is a beta tunnel" banner: bump the chart version?**

Don't do that. In Claude Enterprise, a tunnel whose page shows "This is a beta tunnel" can't be upgraded in place. The banner means that it runs Helm chart 2 (or earlier) or the research preview's Docker Compose file, and the path forward is to replace it with a new tunnel. Never change the old install's chart: with Argo CD or `helm template`, nothing stops chart 3 from replacing that install. Set up the new tunnel next to the old install instead, and keep the old tunnel working until the replacement is done.